The platform lead at a podcast-transcription startup is planning to rename every workload identity. Her workloads are named under `prod.example.com`, the signing keys are published at `oidc-discovery.prod.example.com`, and she assumes the two names must match before the services can call the Claude API.

No rename is needed. In Workload Identity Federation with SPIFFE, the CNCF workload identity standard, the trust domain and the issuer URL are independent and do different jobs. The trust domain, `spiffe://prod.example.com`, scopes the `sub` claim of the JWT-SVID, the signed token that carries the workload's SPIFFE ID. The issuer URL, `https://oidc-discovery.prod.example.com`, is where Anthropic fetches signing keys in `discovery` mode. They do not need to share a hostname.

She keeps the trust domain as it is and registers the discovery provider's public URL as the federation issuer's `issuer_url`.